**My Zoom bot shows an Approve button. When someone clicks it, I assume that arrives as a `bot_notification` event like a slash command does. Right?**

No. A button click arrives as `interactive_message_actions`; `bot_notification` fires when a user messages the bot or uses a slash command. The build-zoom-team-chat-app skill in the Zoom plugin (Anthropic's knowledge-work-plugins repository) handles the click in its own case of the webhook handler. It reads `actionItem`, `toJid` and `accountId` from the payload, checks `actionItem.value`, and answers with `sendChatbotMessage`:

```javascript
case 'interactive_message_actions': {
  const { actionItem, toJid, accountId } = payload;
  
  if (actionItem.value === 'approve') {
    await sendChatbotMessage(toJid, accountId, {
      body: [{ type: 'message', text: '✅ Approved!' }]
    });
  }
}
```

Here `'approve'` is an example value, and the reply body is one plain `message` component.